Priya asked for a custody declaration in her family law clinic and expected finished paragraphs. She received an outline, a checklist and a request to write the first part herself, and she wonders whether something broke.

Nothing did. The draft skill in the legal-clinic plugin, from Anthropic's claude-for-legal repository, follows a teaching setting called `pedagogy_posture` in the supervisor's guide, and its default value is `guide`. In that posture, Claude is told to produce the structure and the checklist and to ask the student to draft each part of the document.

Once Priya writes something, the skill has Claude give feedback on register, reading level, required elements and what she missed. Claude is to offer to fill in a part only after she has tried it once, so her next step is to make that attempt.